**Decision Guide: Writing a Prompt Evaluation Dataset by Hand or Generating It with Claude**

An evaluation dataset is the collection of inputs that gets fed into a prompt in order to test how well the prompt performs. Before evaluating a prompt for Claude, a developer has to decide where those inputs come from and, if Claude writes them, which model does the work.

**Where do the inputs come from?**

There are two ways to create the dataset.

1. Assemble it manually. A person writes each test input.
2. Generate it automatically. Claude receives a prompt describing the kind of test cases wanted and produces them.

The Claude Academy course "Claude with Google Cloud's Vertex AI" takes the second route in its Python example, which evaluates a prompt for AWS coding help.

**Which model should generate the data?**

A faster model such as Haiku makes sense for automatic generation. The reason lies in the purpose of the output: it is test data rather than production output.

**What does generated data look like?**

The three test cases that Claude produced in the course's dataset lesson give a sense of the result:

- Create a Python function to extract the AWS region from an ARN.
- Write a JSON configuration for an AWS Lambda function.
- Develop a regular expression to validate an AWS S3 bucket name.

These are realistic tasks, and together they cover the three output formats that the AWS prompt was meant to handle: Python, JSON and regex.